Inside a server entry of the `mcp_servers` array, `authorization_token` takes the OAuth access token that you obtained for that server. The field belongs to the MCP connector, a beta feature of the Claude Messages API that connects to remote Model Context Protocol (MCP) servers without a separate MCP client. You complete the OAuth flow before calling the API, and you refresh the token as needed.

```json
{
  "mcp_servers": [
    {
      "type": "url",
      "url": "https://example-server.modelcontextprotocol.io/sse",
      "name": "authenticated-server",
      "authorization_token": "YOUR_ACCESS_TOKEN_HERE"
    }
  ]
}
```

The OAuth flow is explained in detail in the MCP specification, under Authorization.